A bike-share operator's developer wants to tell apart the database requests that come from Claude's scripts, and she has been guessing from timing. The information is already in each request.

With programmatic tool calling, Claude's code calls your tools in a code execution container (`code_execution_20260120` or later). Each call surfaces as a `tool_use` block:

```json
{
  "type": "tool_use",
  "id": "toolu_abc123",
  "name": "query_database",
  "input": { "sql": "<sql>" },
  "caller": {
    "type": "code_execution_20260120",
    "tool_id": "srvtoolu_xyz789"
  }
}
```

The `caller` object has two fields. Its `type` is the code execution tool version, and its `tool_id` is the `srvtoolu_...` ID of the code execution call that made the request. The block's own `id` starts with `toolu_` and sits beside the tool's `name` and `input`. Checking whether `caller` names a code execution version replaces the guesswork.